A logistics company's dispatch assistant runs Claude on more than one cloud, and its Amazon Bedrock deployment calls bedrock-runtime through Converse. The developer wants to add routing instructions partway through a shift-long conversation and asks where that works.

Mid-conversation system messages, meaning a `{"role": "system"}` message appended to `messages` on a supported model such as claude-opus-5-5, are stable on these platforms:

- Claude API
- Amazon Bedrock
- Claude Platform on AWS
- Claude Models on Google Cloud (Anthropic managed)
- Claude Models on Google Cloud (Google managed)
- Microsoft Foundry

One condition affects this team directly. On Amazon Bedrock's bedrock-runtime, the feature is stable through InvokeModel only and is not available through Converse. The dispatch assistant's bedrock-runtime calls therefore need to use InvokeModel in order to carry system messages in the middle of a conversation.